Step 3 of the use-case-triage skill in Anthropic's ai-governance-legal plugin (claude-for-legal repository) is the red line check. Red lines are the team's automatic refusals, recorded in the practice profile at `~/.claude/plugins/config/claude-for-legal/ai-governance-legal/CLAUDE.md`. If a proposed AI use case triggers one, even partially and even in a charitable reading, Claude is told to say so immediately and call it an automatic no. The outcome must not be softened. Any claim that the situation is different is a conversation for legal sign-off, not a triage call.